**Q: If I run `/design-system audit` from Anthropic's Design plugin, what is the report supposed to contain?**

The design-system skill's audit template, headed "Design System Audit", has five parts. It opens with a summary giving the number of components reviewed, the number of issues found and a score out of 100:

```markdown
**Components reviewed:** [X] | **Issues found:** [X] | **Score:** [X/100]
```

A naming consistency table follows, listing each issue, the components affected and a recommended standard to adopt. After that come a token coverage table, which deals with design tokens (the atomic values, such as colors and spacing, that define the visual language), and a component completeness table. The report ends with three priority actions, starting with the most impactful improvement.